An ulcer whose depth the note never stages is coded with unspecified severity (L97.x19). Only when the depth is staged in the note can a severity character be used, as in L97.x1x "limited to breakdown of skin". The case illustrates a wider ban on inference that also covers laterality, chronicity, episode type, severity grades and links between diabetes and its complications. Claude is given this rule by the icd10-cm-skill in Anthropic's Claude for Healthcare plugin.